**Q: People on my team say "TTFT" when discussing our Claude chatbot's speed. I always took it as another word for latency. Same thing?**

They are related but not identical. TTFT, time to first token, measures how long a model takes to generate its first token, and it is one component of overall latency. That is the definition in the evaluation set of the Claude Cookbook "Retrieval augmented generation" guide (July 2, 2024, written for Claude 3-era models), which also notes that TTFT is particularly important for the responsiveness of interactive applications. A chatbot is that kind of application, so your team has reason to track TTFT, though the figure does not describe the latency of the whole response.